**Agent juggling several projects guesses wrong about what I'm after**

*I send my long-running Claude Fable 5 agent one-liners like "pull last week's numbers", and it has to guess which project I mean and why. How should I phrase requests?*

Say what the request is for. Claude Fable 5 tends to perform better when the prompt states the intent, because that context lets it link the task to relevant information instead of inferring your purpose. This matters especially for long-running agents that draw on multiple workstreams, like yours. A template:

```text
I'm working on [the larger task] for [who it's for]. They need [what the output enables]. With that in mind: [request].
```

For your example, name the project, who will read the numbers and what they'll decide with them, then ask for the pull.